Is a freshly drafted breach notice serious enough to track alongside the company's other disputes? A deputy general counsel at a hospital supplier faces that question with each letter and wants it judged by her department's own standard. In the `litigation-legal` plugin of Anthropic's claude-for-legal repository, the `demand-draft` command takes up the question after the demand letter is drafted. It assesses materiality with a heuristic drawn from the house file:

```
~/.claude/plugins/config/claude-for-legal/litigation-legal/CLAUDE.md
```

It then offers to create a matter, the plugin's term for a dispute tracked in the portfolio log. This is an offer, so she says yes or no. The step exists because not every demand letter rises to a tracked matter; small-dollar payment demands and routine collections don't need a log row.